`cache_control`, `allowed_callers`, `defer_loading` and `strict` are the generic properties that any tool definition in the Claude Messages API can carry, and the advisor tool accepts all four. That beta tool (type `advisor_20260301`, header `advisor-tool-2026-03-01`) connects an executor model doing a task to a higher-intelligence advisor model. The four sit beside its own parameters: `type`, `name`, `model`, `max_uses`, `max_tokens` and `caching`.